A lawyer at a medical staffing agency reads through a letter that first looked routine and realizes it is the start of a serious dispute that needs ongoing tracking. He would rather not retype the details he has already gathered.

The litigation-legal plugin from Anthropic's anthropics/claude-for-legal repository covers this escalation. When an item in `inbound/`, the folder for incoming legal correspondence, should itself become a tracked matter, the triage hands off to this command with fields pre-populated:

```
/matter-intake
```

A matter is an entry in the tracked portfolio kept under `matters/`. Once it is created, the new matter's `matter.md` cross-links back to `inbound/[slug]/`, the item's own folder, where the original letter and its `triage.md` analysis are kept. Anyone opening the matter later can follow that link to the correspondence that began it.